# Design note: limiting who can reach Safety Cases data

The Safety Cases API (beta, within the Compliance API) exposes the Safety Cases that Anthropic sends an organization and accepts the team's responses. On each supported platform the grant of access is broad, so the design question is who holds it.

**Claude Platform.** Access can't be narrowed by choosing scopes, since an organization admin selects none when creating a Console Admin API key. While the API is available to the organization, each new key of that kind gets Safety Cases access, and it keeps the other powers of a Console Admin API key, such as workspace management. The controls are limiting who creates and holds keys and deleting unneeded ones.

An inventory should include other keys too:

- `read:org_audit` keys can, where the API is available, read Safety Cases and Safety Notices for their own organization only, provided it has a parent organization.
- `read:org_audit` and `read:compliance_user_data` keys can read flagged messages in some organizations, and some of them can do so across all organizations under their parent.

Message content is the separate concern because cases and notices never carry a prompt or response. Alongside a Console Admin API key, reading a flagged message calls for an access token.

**Claude Platform on AWS.** The caller's IAM principal needs the Safety Case actions plus the two AWS STS actions required of every caller. The Safety Case actions apply to all workspaces, so grant them sparingly.

**Claude Models on Google Cloud (Anthropic managed).** The Safety Cases permissions, included in `roles/claude.admin`, also span all workspaces and deserve the same restraint.